Wen maintains an internal model gateway that already issues its own tokens. He wants colleagues to avoid signing in once to get Claude Desktop's settings and again to use the model, and he would like the device profile to stay minimal.

The device-code mode for a bootstrap server fits. A bootstrap server is the HTTPS endpoint that returns each user's Claude Desktop configuration, and in this mode it, or the gateway it fronts, acts as the authorization server. It must implement RFC 8414 discovery and the RFC 8628 device-code grant. The MDM profile needs only `bootstrapUrl`. One sign-in covers both the configuration fetch and inference when they share an origin: the bearer is reused when `inferenceGatewayBaseUrl` shares the `bootstrapUrl` origin and `inferenceCredentialKind` is `interactive`.